More than 80 delegate methods ("80+") need an implementation before a Zoom Video SDK for Windows delegate class will build. Leaving some out leads to the error "Cannot instantiate abstract class", according to the common-issues guide in the partner-built Zoom plugin (anthropics/knowledge-work-plugins). The sample fix writes each method as an override with nothing inside its braces, as these three lines show:

```cpp
void onSessionJoin() override { }
void onSessionLeave() override { }
void onError(ZoomVideoSDKErrors, int) override { }
```

The same has to be done for every remaining method of the base class, `IZoomVideoSDKDelegate`.